**Enterprise Frontier Safeguards save refused, Compliance API is off. Related?**

*Claude Platform on AWS workspace.*

Yes, through Access Transparency, the feature that records Anthropic personnel access to the data it covers. Enabling Enterprise Frontier Safeguards (EFS, in beta) for a workspace also enables Access Transparency for that workspace, unless it's already on. Access Transparency can't turn on while the Compliance API is off, and in that case Anthropic refuses the save.

Find the **Compliance API** toggle on the Compliance page of the Claude Console, make sure it's on, and save again. Be aware of what a successful save commits you to: once Access Transparency is on, you can't turn it off.